**Dreaming in Claude Managed Agents happens between sessions, not during one. Correct?**

Correct, going by the description of the Code with Claude session on memory and dreaming, which places dreaming between an agent's sessions. That description assigns dreaming two jobs in that interval: it verifies the memory, and it enriches the memory. In other words, dreaming acts on memory itself, checking it and adding to it. The same Code with Claude session pairs dreaming with memory as the two things that make Claude Managed Agents into self-learning systems, and it discusses design considerations for memory architectures alongside its account of how dreaming does this verifying and enriching.